**Q: I keep re-explaining the same things to Claude in every new session. Someone pointed me to the Kemory Plugin. What does it actually do about that?**

The Kemory Plugin, listed on the Claude marketplace, provides persistent cross-session memory via Kemory, meaning memory that lasts from one session to the next. Its listing describes three parts that work toward this. The first is a set of hooks, which run at set moments such as the start of a session and which, according to the listing, "keep recall quality improving." The second is a skill for using memory well. The third is session capture, which the listing describes as opt-in, so capture is something you choose to turn on.